For a report on endocrine disease prevalence, a population health analyst wants to start broad and narrow down, without guessing disease names one at a time. The `get_by_category` tool of Claude's ICD-10 connector navigates diagnosis codes in that way. It accepts a chapter, given as a single letter such as "E" for Endocrine diseases, or a 3-character category such as "E11" for Type 2 Diabetes. He first asks Claude to show diagnosis codes in chapter E, then moves into category E11 once he decides to focus on Type 2 Diabetes. The tool is for diagnosis codes. To browse ICD-10-PCS procedure codes by anatomical system, the connector offers a separate tool, `get_by_body_system`.